**Choosing a new cap that will be accepted**

A Claude Managed Agents session capped at `"50"` (50 US cents) can pause at its budget having consumed `"53"`, since the request that crossed the cap ran to completion. Updating the cap to `"51"` would fail, because a new `max_list_cost` must be strictly greater than consumed cost. Reusing the reported figure exactly is also unsafe: it is rounded to whole cents and may be slightly under the exact total being checked. In the Managed Agents beta, add at least one cent, giving `"54"` or more here, to the value read from `usage.list_cost`.